**`region: global` on a `vertex` upstream**

`region: global` tells a Claude apps gateway's `vertex` upstream, the `gateway.yaml` entry for Google Cloud's Agent Platform, to use the platform's global endpoint instead of a regional one. Google then routes each request to an available region, so you don't track which models are available in which region. A specific value such as `us-east5` behaves differently: it pins every request to that region.

```yaml
upstreams:
  - provider: vertex
    region: global
    project_id: example-prod
    auth: {}
```